An account executive finally has a meeting with a giant retailer, but the retailer's NDA contains a term her company's form doesn't allow. She doubts the retailer will change a word and wonders who decides whether to sign anyway.

Guidance for this comes from the nda-review skill in the commercial-legal plugin of Anthropic's claude-for-legal repository, which triages NDAs into GREEN, YELLOW or RED, where RED stops the NDA before anyone wastes time. According to the skill, Fortune 500 counterparties generally won't negotiate NDAs. It tells Claude to calibrate by asking whether the RED flag is truly a deal-breaker or merely "different from our form". If the business relationship matters, the real call is whether to accept the counterparty's paper, meaning its version of the NDA. Claude is instructed to escalate that decision and not to make it.